`limit` is an optional numeric query parameter of List project attachments (`GET /v1/compliance/apps/projects/{project_id}/attachments`) in the Claude Compliance API. It sets the maximum number of results that a response contains. The default is 20, the minimum is 1 and the maximum is 100. This request asks for up to 50 attachments:

```
GET /v1/compliance/apps/projects/{project_id}/attachments?limit=50
```